**Q: Did Anthropic publish any safety testing for Claude Haiku 4.5? All I find on the developer side is specs and prices.**

Yes. The document you want is the Claude Haiku 4.5 system card, which records the model's safety evaluations and the decisions made about its deployment. Anthropic hosts it on anthropic.com, not on platform.claude.com where the developer documentation lives:

https://www.anthropic.com/claude-haiku-4-5-system-card

This card is about Claude Haiku 4.5, the legacy model released on October 15, 2025, so cite it for that version. Despite the similar name, it is unrelated to the system prompt, which is the prompt Claude Haiku 4.5 uses on claude.ai and the Claude apps and which is published on a separate page.